Managers at a bakery chain use a chat assistant to call staff meetings. When an invite list is too long, the tool reports only "failed", which says nothing about the cause or the limit.

On the Claude API, the text inside an error `tool_result` is what Claude works from, so it should state the problem. Anthropic's calendar example shows the effect with `claude-opus-5-6`. The user asks for an all-hands with 15 people, the Python tool raises `ValueError("Too many attendees (max 10)")`, and the loop returns that message with `"is_error": True`. The example's expected reply is:

```text
I tried to schedule the all-hands but the calendar only allows 10 attendees per event. I can split this into two sessions, or you can let me know which 10 people to prioritize.
```

The bakery's tool should likewise name both the reason and the number in its exception message.